# Reference card: what `claude plugin eval` does when you pass no options

`claude plugin eval` runs a Claude Code plugin's eval cases and requires v2.1.269 or later. This card lists several of its defaults alongside the flags that change them.

| Question | With no flag | Flag that changes it |
| :- | :- | :- |
| Where are the cases? | The manifest's `experimental.evals`, else `evals` | `--eval-dir <dir>`, a directory below the plugin |
| Which model is tested? | The case's `model`, else `ANTHROPIC_MODEL` if set, else Claude Code's default | `--model <model>` |
| Which model do `llm` and `baseline` graders use? | The model for background tasks | `--judge-model <model>` |
| Does each case's `scaffold_script` run? | No | `--scaffold` |
| Is the first-run trust prompt skipped? | No | `--trust-plugin`, meant for CI |
| Which mode mocks MCP servers? | `record` | `--mocks <mode>`, either `record` or `off` |

Two flags shape the output. `--json` sends the result document to stdout, or to a file when you follow it with a `.json` path. `--no-publish` keeps the HTML report local.

This run executes the scaffold scripts, turns mocks off, and saves the results:

```bash
claude plugin eval ./formatter --scaffold --mocks off --no-publish --json out.json
```

The command has further options beyond the commonly used ones, among them `--case`, `--tag`, `--output-dir`, `--report`, `--allow-real-servers`, `--keep-temp`, and `--verbose`. For the full list, run `claude plugin eval --help`.